An IT helpdesk agent handles both quick ticket lookups and tangled network problems. Since its developer added a reminder to ask a stronger model for guidance, even the lookups trigger a consult. The agent uses the advisor tool (beta, Claude Messages API, header `advisor-tool-2026-03-01`), and the reminder is its mid-conversation nudge. The nudge raises the advisor call rate, which can push trivially simple tasks into an unnecessary consult.

For mixed workloads there are two adjustments. One is raising `NUDGE_TURN`, the loop's constant for the assistant turn that the reminder precedes, from 2 to 3, so two-turn tasks finish before it fires. The other is gating the nudge on a task-complexity signal already computed. In Python:

```python
NUDGE_TURN = 3

# alternative: is_complex is the application's own signal
if turn == NUDGE_TURN - 1 and not advisor_called and is_complex:
    messages.append({"role": "user", "content": NUDGE_TEXT})
```

`advisor_called` tracks prior advisor calls, and `NUDGE_TEXT` is the reminder.